**Q: How often to poll an MCP task? Fixed one-second loop okay?**

A fixed loop is risky. In SEP-2663, the Tasks Extension proposal for the Model Context Protocol (created 2026-04-27, Final), clients check for task completion by sending `tasks/get` requests, and they SHOULD respect the `pollIntervalMs` value given in responses. That field is the server's suggested polling interval in integer milliseconds; a value of `5000` asks for five seconds between polls.

The interval MAY change during the task's lifetime, so take it from each new response instead of caching the first one. Servers MAY rate-limit clients that poll more frequently than the recorded `pollIntervalMs`, which a one-second loop would do against a value of `5000`. The current MCP specification holds any requirements changed since finalization.